After two travel-photography startups merged, their combined engineering team ended up split: half builds on Google Cloud, half on AWS. Both halves want the same autonomous agent for tagging and captioning photo collections, and neither wants to move.

Claude Managed Agents, the pre-built agent harness that runs in managed infrastructure, is offered in four places, in beta on each:

- Claude API
- Amazon Bedrock
- Claude Platform on AWS
- Claude Models on Google Cloud (Anthropic managed)

The Google Cloud engineers can use the last of these, and the AWS engineers have two options. Identical behavior everywhere should not be assumed, however. On the three cloud platforms, some features and session behavior differ from the Claude API, so the team should check each platform's differences before sharing one design between the two halves.